**Q: What goes in the performance disclaimer template in Claude for Financial Advisors?**

A: Four points: past results, risk of loss, fees and the benchmark. The template appears in the SEC compliance checklist of Anthropic's Claude for Financial Advisors plugin, a snapshot of the rules as of July 2026, and reads: "Past performance is not a guarantee of future results. All investing involves risk, including possible loss of principal. Performance shown is net of fees unless otherwise stated. [Benchmark] shown for comparison; you cannot invest directly in an index." Like the checklist's other disclosure templates, it is to be adapted to the firm's approved language.